Claude Opus 5.6 (`claude-opus-5-6`) has higher prices than Claude Sonnet 5.6, Claude Sonnet 5.5 and Claude Sonnet 5. The difference applies on both sides of a request, to input and to output. An application migrating from any of these three Sonnet models to Claude Opus 5.6 should account for the higher prices.